**Q: Quick sanity check before I write our onboarding notes: "Claude Managed Agents uses adaptive thinking on every model." Accurate?**

Almost, but the sentence needs an exception. Claude Managed Agents uses adaptive thinking on every model except the Claude 4.5 models, such as Claude Haiku 4.5 and Claude Opus 4.5. Those run with extended thinking.

The two modes work differently. Adaptive thinking lets Claude determine whether to think and how much. Extended thinking has Claude think against a token budget, and in Managed Agents that budget is fixed and can't be changed.

A corrected line for your notes: "Managed Agents uses adaptive thinking, except on Claude 4.5 models, where it uses extended thinking with a fixed budget." Add that nobody selects the mode by hand, because an agent has no `thinking` field.